Three teammates on macOS, Linux and Windows share a copy of the Claude apps gateway AWS Terraform module from anthropics/claude-code, and their CI maintainer wants every machine to use the same provider builds.

The module's `versions.tf` pins providers by range only, so without a committed lock file the registry serves the newest build within the range. The module's README recommends running this once in the team's copy:

```bash
terraform providers lock -platform=linux_amd64 -platform=linux_arm64 \
  -platform=darwin_amd64 -platform=darwin_arm64 -platform=windows_amd64
```

The maintainer then commits `.terraform.lock.hcl` and drops its line from `.gitignore`. A lock that covers all of these platforms gives hash continuity across machines and CI, and it turns provider upgrades into diffs that the team can review.